**I have the subagent's ID in Python. Which option do I pass it to?**

It goes in the prompt text. To resume a subagent in the Claude Agent SDK, the second `query()` names the agent ID in its prompt, while the `resume` option takes the session ID from the first query. In this Python example, `agent_id` was parsed from the Agent tool result, `session_id` was captured from the first query's messages, and `AGENTS` is the same dictionary of agent definitions that the first query used:

```python
async for message in query(
    prompt=f"Resume agent {agent_id} and list the top 3 most complex endpoints",
    options=ClaudeAgentOptions(
        allowed_tools=["Read", "Grep", "Glob", "Agent"], agents=AGENTS, resume=session_id
    ),
):
    if hasattr(message, "result"):
        print(message.result)
```

The resumed subagent retains its earlier tool calls, results, and reasoning.